**Which credential kind goes with `inferenceGatewayOidc`? And does every gateway with SSO need it?**

Pair it with `inferenceCredentialKind` set to `interactive`. That is the combination Claude Desktop on 3P (third-party deployments) uses when an external identity provider handles gateway sign-in.

Not every gateway needs the key. If your gateway runs its own sign-in and serves `<baseUrl>/.well-known/oauth-authorization-server`, leave `inferenceGatewayOidc` unset.

```json
{
  "inferenceCredentialKind": "interactive",
  "inferenceGatewayOidc": {
    "clientId": "<client-id>",
    "issuer": "https://login.microsoftonline.com/{tenant-id}/v2.0"
  }
}
```

The key is deprecated, with no end date. Its successor, `inferenceIdpOidc`, uses a different credential kind, `external-idp`, and should be adopted once every desktop in the fleet is on a release that reads those settings.